Searching for older versions has eaten an afternoon for a developer at a crop-monitoring startup, who likes to skip "point zero" software and assumed an earlier sample Compose file or an earlier build of chart 3 must exist for the Claude connection. Neither was published earlier. Release 3.0.0 of the MCP tunnel stack in Claude Enterprise came out on December 15, 2026, and it was the first published release of Helm chart 3. It was also the first published release of the reference Docker Compose file. Going lower would fall outside support as well, since Anthropic supports Helm chart 3.0.0 and later, along with the images of those releases. The developer can start from 3.0.0 on either Helm or Docker Compose, and should verify the release before deploying, a step that is the same on both.